**If my code covers the three error codes listed for the Claude API's Message Batch results endpoint, have I covered every way the call can fail?**

No. The codes `claude_code_key_creator_not_member`, `cmek_key_disabled` and `organization_on_hold` are the ones listed specifically for Retrieve Message Batch results (`GET /v1/messages/batches/{message_batch_id}/results`), and all of them use HTTP status 400. On top of those, every method in the Claude API can return the general HTTP errors, and the batch results endpoint is no exception.

Your handler therefore needs two parts. One checks `error.details.error_code` in the response body for the three specific codes. The other deals with the general HTTP errors that any API method may send back.